**Checksum verification for Compliance API downloads: what exactly do I hash?**

It depends on whether you fetched a file or an artifact from your Claude Enterprise organization's chats.

For a file, hash and measure the content the endpoint serves. The `size_bytes` and `md5` fields describe what claude.ai stored, which can be a processed image or extracted text, so the user's original upload is the wrong thing to compare against.

For an artifact (a versioned document Claude wrote in a chat), Get artifact metadata computes `size_bytes` and `md5` over the UTF-8 encoding of the version's text. Parse the JSON from the artifact content endpoint and check only its `content` value, never the whole response body. In Python, with `body` as the parsed response:

```python
import hashlib

data = body["content"].encode("utf-8")
size = len(data)
digest = hashlib.md5(data)
```